A florist-delivery company routes all its Claude traffic through one home-made HTTP helper. The developer wants a rule for the helper: which calls must say which workspace they belong to, and which can go without?

On Claude Platform on AWS, that information travels in the `anthropic-workspace-id` header, which identifies the workspace a request targets. The rule splits by kind of request:

| Request | Header |
| --- | --- |
| Inference and resource requests, such as the Messages API, Models API, Files API and Claude Managed Agents endpoints | Required |
| Admin API requests | Not required |

So drafting a bouquet card through the Messages API, uploading a product sheet through the Files API and calling the Models API all need the header, while the helper's Admin API calls can be sent without it. The SDK's platform client (`AnthropicAWS` in Python, in beta) handles the header itself.